**Q: If the employee is under 40, is the release review basically done once the federal older-worker rules are ruled out?**

No. Separately from OWBPA, the federal law for employees 40 or over, the `termination-review` skill in the employment-legal plugin of Anthropic's claude-for-legal repository has Claude consider three further kinds of limits on the release.

The first is state-specific waiver restrictions, since some states limit what can be released or require specific language. The second is federal or state restrictions on non-disclosure or non-disparagement clauses that relate to sexual harassment, discrimination or other protected categories. The third is separation-agreement rules on activity protected by the NLRA. Any state-law release rules or clause restrictions that apply are listed in the severance and release part of the default memo.